**Q: My dream read a lot of session transcripts, yet `input_tokens` looks small. Isn't that field the total input?**

It isn't the total. In the Claude Dreams API (beta), where a dream is an asynchronous job that reorganizes a memory store using past sessions, `usage.input_tokens` counts only the input tokens that weren't read from or written to the prompt cache. Input that went through the cache is reported in two other fields: `cache_read_input_tokens` for tokens read from it and `cache_creation_input_tokens` for tokens written to it. Check those when `input_tokens` seems low.

The fourth field, `output_tokens`, counts the tokens that the model generated for the dream. All four counts update while the dream is `running`.